**Q: If I move a workload from api.anthropic.com over to Claude Platform on AWS, does the way my data is kept change? And is there a no-storage option I can switch on?**

The policy stays the same: Claude Platform on AWS follows the data retention policy of the first-party Claude API, with Anthropic as the data processor.

The option you're describing is zero data retention (ZDR), under which prompts and responses aren't stored at rest after the API response comes back, except where needed to comply with law or combat misuse. It is available on request. To have it enabled on Claude Platform on AWS, get in touch with your Anthropic account representative. Not every API feature is ZDR-eligible, so check the features that you use.